Task budgets are a Claude API beta, enabled under the name `task-budgets-2026-03-13`. In the Anthropic Ruby SDK, the budget is a hash of two keys, `type: :tokens` and `total`, nested under `task_budget` inside `output_config`. The call goes through `client.beta.messages.create`, because `betas:` is valid only on `client.beta` methods. The request still carries `max_tokens`, along with `tools` and `messages`.

```ruby
response = client.beta.messages.create(
  model: :"claude-opus-5-6",
  max_tokens: 16000,
  output_config: { task_budget: { type: :tokens, total: 64_000 } },
  tools: [...],
  messages: [...],
  betas: ["task-budgets-2026-03-13"]
)
```